Real people, in the view of Anthropic's small-business plugin, write one thing or a messy list, skip padding, leave their paragraphs "lumpy," and punctuate with commas and periods. Five habits therefore give away a generated email: a balanced trio of parallel bullets, a sentence repeating the one before it, paragraphs of identical length, em dashes throughout, and a closing that sums up the message. The outreach-composer skill lists these as "structural tells" in its reference file, the Slop Test.